A molecule's solubility and permeability have two key drivers, according to Inductive Bio's Claude marketplace listing. One is lipophilicity, which is measured as LogD. The other is acid/base ionization, which is described by pKa. Both are physicochemical properties, and users can reach models for LogD and pKa through the Inductive Bio MCP server.